Level 3 is the as-needed tier of an Agent Skill on Claude Platform, made up of the materials bundled beside `SKILL.md`. It has three types of content:

- **Instructions:** additional Markdown files, such as `FORMS.md` and `REFERENCE.md`, that contain specialized guidance and workflows.
- **Code:** executable scripts, such as `fill_form.py` or `validate.py`, that Claude runs using bash.
- **Resources:** reference materials, for instance database schemas, API documentation, templates or examples.

An Agent Skill is a directory on a virtual machine's filesystem, so each of these is a file that Claude can read or run.